**We'd like to host our plugin zips on the same origin as our inference gateway. Can Claude Desktop reuse the gateway auth, or do we need a second credential?**

It can reuse it. Claude Desktop v1.32352.0 (2026-08-17) added the value `inferenceCredential` to `allowedPluginMarketplaces[].credentialKind`, in beta at that release. With this value, marketplace fetches carry the same bearer credential that the app already sends to the gateway for inference.

The value is meant for `url` marketplaces, meaning a hosted `marketplace.json` with zip-archive plugins, that are on the inference gateway's own origin. In JSON configuration, an entry looks like this:

```json
{
  "plugins": {
    "marketplaces": [
      {
        "source": "url",
        "url": "<string>",
        "credentialKind": "inferenceCredential"
      }
    ]
  }
}
```

Add `manifestSha256` when `installationPreference` is `auto_install` or `required`.